**Q: Do I have to poll the controller in a loop to notice when Zoom AI Companion changes state in my Android app? I figured there are no callbacks for it.**

Polling isn't needed, because the Zoom Meeting SDK for Android has callbacks. The AI Companion reference in the partner-built Zoom plugin for Claude (Anthropic's knowledge-work-plugins repository) passes an `InMeetingServiceListener` to `inMeetingService.addListener(...)` and overrides two methods. `onAICompanionActiveChanged(boolean isActive)` reports active-state changes, and `onAICompanionFeaturesChanged()` is where you re-check features with `getAvailableFeatures()` on your `InMeetingAICompanionController`, named `aiController` below.

```java
inMeetingService.addListener(new InMeetingServiceListener() {
    @Override
    public void onAICompanionActiveChanged(boolean isActive) {
        Log.d("AICompanion", "Active state changed: " + isActive);
    }

    @Override
    public void onAICompanionFeaturesChanged() {
        List<AICompanionFeature> features = aiController.getAvailableFeatures();
    }
});
```